Every Friday, a customer support lead tries to remember to write a summary of the week's activity in a busy Slack channel, and some Fridays he forgets. He would like the summary to happen without anyone having to ask for it each time.

Claude Tag, Anthropic's product that puts Claude in Slack as @Claude, handles this through standing instructions. A standing instruction is a direction that is set once, after which @Claude works without needing a mention, now or in the future. The support lead can tell @Claude to run a weekly digest and leave it at that.

Anthropic's examples of standing instructions also include watching a channel, running routines, flagging anything urgent and paging the right person, any of which he could set up for the same channel.